**Timeline: Freedom Forever's adoption of Claude Agent SDK**

Anthropic's case study of the solar installer Freedom Forever gives durations for several stages of its move to agents.

**Before automation.** The permit team read utility email by hand. The company processes about 5,000 permits a month, each filed through a utility's or municipality's own website, forms and approval process, and each generating several messages, from receipt confirmations to approval notifications. Hundreds of utility companies sent updates, backlogs kept growing, and some emails waited weeks while customers' projects stood still.

**About three weeks.** The team developed a web automation benchmark and tested agent frameworks on it. Claude Agent SDK proved the easiest to build on.

**Two weeks later.** The first production agents launched.

**First month of production.** The permit email processing agent, the company's highest-volume deployment, worked through approximately 19,000 emails from hundreds of utility companies. It sorts messages into types such as inspection communications, payment requirements and correction requests, pulls out the relevant data, and acts on it.

**The backfill.** When the team ran a backfill, the agent surfaced emails that had sat unprocessed for three weeks on average. A couple dozen customers were waiting on permit action before their installations could proceed, and the agent moved those projects forward.

**Later expansion.** In a step the case study calls recent, Freedom Forever migrated its sales support agent from another framework to Claude Agent SDK. That agent is an inbound line that over 10,000 sales representatives can call or text to understand their pipeline, navigate company processes and interact with internal systems.